**Q: After a long planning session in Claude Code, is there a way to approve the plan but drop all the planning context?**

There is a setting for that: `showClearContextOnPlanAccept`. When it is enabled, the list Claude Code shows for a finished plan in plan mode gets an extra entry at the top. That first option approves the plan and clears the planning context in one step.

It joins the usual choices, which are **Yes, and use auto mode** (its label varies with the session), **Yes, manually approve edits**, and **No, keep planning**. If your approval prompt shows only those three, check whether `showClearContextOnPlanAccept` is enabled. As with any approval, accepting the plan exits plan mode and Claude starts editing.